`slack_channel_set_up_settings_conflict` is an error code that Delete Bundle Domain can return. That beta Claude API method deletes a Claude Tag Bundle Domain, and it pairs this code with HTTP status 409. As with the method's other specific codes, the value appears in the response body under `error.details.error_code`.